The reliable knowledge cutoff of a Claude model is the date through which its knowledge is most extensive and reliable. For Claude Opus 4.8, that date is January 2026. Anthropic also lists a separate value, the training data cutoff, and on Claude Opus 4.8 it is January 2026 as well, so the two cutoffs fall in the same month.